# Advice column: fast labels for thousands of listing photos

**Dear Platform Desk,** I run a second-hand furniture marketplace. I pasted a few listing photos into claude.ai and liked the category labels that came back. Can my server get such labels for every upload, quickly, with sellers writing in several languages? *Swamped in Sofas*

**Dear Swamped,** it can. Claude Platform opens the models used in claude.ai and Claude Code to programmatic access.

Photos and languages won't narrow your choice, because all four current models take text and image input, return text, are multilingual and support tool use. Their API model IDs are `claude-fable-5-2` (Claude Fable 5.2, the most capable), `claude-opus-5-6` (Claude Opus 5.6, for complex projects), `claude-sonnet-5-6` (Claude Sonnet 5.6, for everyday tasks) and `claude-haiku-5-5` (Claude Haiku 5.5, the fastest).

Your letter describes high volume and impatient sellers, which matches the purpose of Claude Haiku 5.5: high-volume, latency-sensitive tasks. Its rates start from $0.10 per million input tokens and from $0.50 per million output tokens. Claude Sonnet 5.6, the best blend of speed and intelligence, costs $2 and $10. A month of 50 million input and 5 million output tokens would therefore run from $7.50 on Claude Haiku 5.5 and $150 on Claude Sonnet 5.6. If you ever consider Claude Opus 5.6 or Claude Fable 5.2 and your organization uses zero data retention, check the data retention requirements first.

One more decision remains: who runs the agent loop. You can run it yourself on the Messages API, or Claude Managed Agents can run the loop, tools and sandbox for you. One photo in and one label out is a single-turn response, so the Messages API is your fit.